`temperature` and `top_p` should both be omitted when OpenAI SDK code targets Claude 4.7 and later models or Claude Mythos Preview through Claude's OpenAI SDK compatibility layer. These two sampling fields are tightly restricted on those models. Any `temperature` under 1 returns a 400 error. For `top_p`, the default is `0.99`, and every different value returns a 400 error as well. Dropping the pair from the request avoids both failures.